A museum's audio-guide script builder records which web lookup produced each piece of source text. Its code assumes that the result is always the item after the call in the same list. When Claude also calls the museum's `catalog_lookup` function, the records come out empty.

Position is the wrong key on the Claude API. A server tool call, one that Anthropic runs, is a `server_tool_use` block with an `id`, and its result block carries that value in `tool_use_id`. In a turn that mixes server and client tools, the call arrives in the first response and the result in the second, which does not repeat the call.

First response:

```json
{ "type": "server_tool_use", "id": "srvtoolu_01HxbWnMRmbWyMfUtJKC45rA", "name": "web_fetch", "input": { "url": "https://example.com/article" } }
```

The second response holds a `web_fetch_tool_result` whose `tool_use_id` is `srvtoolu_01HxbWnMRmbWyMfUtJKC45rA`. Store calls by `id` across responses and look results up by that value.